**Finding every assertion the Claude Code mod test kit offers**

A backend engineer is writing his first TypeScript tests for a Claude Code mod, plugin code whose hooks respond to events such as tool calls and commands. He is used to another test library and keeps typing check names from memory, then running the tests to see which ones exist.

Guessing is unnecessary. The `expect` function exported by `claude-code/testing` comes with its own set of assertions, the methods that follow the checked value, such as `toEqual` and `toHaveLength`. To see all of them, he opens the types for his build of Claude Code and searches `claude-code/index.d.ts` for this text:

```text
type Matchers
```

That search gives the full list. Any assertion from it goes after the value, as in `expect(answer.text).toBe('ok')`, and he runs the finished tests with `claude plugin test`.